The dcf-model skill in Anthropic's financial-services repository defines the sensitivity tables of a discounted cash flow (DCF) model as "simple grids with formulas in each cell." It separates them from Excel's Data Table feature (Data → What-If Analysis → Data Table), which it describes as a specific Excel tool that can't be used. Leaving a placeholder note that asks the user to run Data Table counts as an error under the skill: it requires manual intervention, so the delivered model is neither immediately usable nor client-ready.